Spend control for Resumable Messages, a beta feature of the Claude API that continues a paused turn with further requests, depends on who does the resuming. When application code resumes every pause, that code should add up the `usage` of each request in the turn and stop resuming once the total reaches a limit the developer chose for the turn. When the SDK resumes automatically, the developer should set the SDK's limit on resuming requests.